**Q: I'd like to know when a plugin was installed, which project it belongs to, and whether the project's shared settings turn it on. Does Claude Code expose that?**

Yes, through `claude plugin list --json`, though each field appears only for certain plugins:

* `installedAt` and `lastUpdated` are ISO timestamps of the install and of the last update. Only marketplace installs have them.
* `projectPath` names the project that the install belongs to, for `project` and `local` scope only.
* `projectEnabled` is a boolean saying whether the project's shared `.claude/settings.json` turns the plugin on. It is for marketplace installs only and requires Claude Code v2.1.285 or later.

`projectEnabled` is a different field from `enabled`, which reflects your merged settings rather than that one shared file.